**50,000 characters: the accessibility tree limit**

Fifty thousand characters is the most output that a single accessibility-tree read returns in the browser toolset of the Claude Messages API. A page whose tree runs past 50,000 characters calls for a narrower request, either with a lower maximum tree depth through `depth` or with an element reference in `ref` that starts the read at a subtree. This limit belongs to the `read_page` tool. A shallower read looks like this:

```json
{
  "depth": 8
}
```